**marketplace.json for Claude Code: where does it go, and which fields are mandatory?**

Save it in the `.claude-plugin/` folder of your marketplace directory. For a marketplace called `my-marketplace`, the path is `my-marketplace/.claude-plugin/marketplace.json`.

Three top-level fields are required:

- `name`
- `owner`
- `plugins`, which is an array

Every object inside `plugins` is called a plugin entry and describes one plugin. An entry has two required fields of its own: `name` and `source`, the latter telling Claude Code where to fetch the plugin.

```json
{
  "name": "my-marketplace",
  "owner": { "name": "Your Name" },
  "plugins": [
    { "name": "my-first-plugin", "source": "./plugins/my-first-plugin" }
  ]
}
```